Choosing a timeout was the last open question for a textile mill's assistant. Its slowest custom tool, a weave pattern simulation, takes up to 15 minutes, and a crashed worker once left a conversation hanging for a whole shift.

The simulation is an async tool call on the Claude API, answered first with a running result and later with its output. When Claude ends its turn while the call runs, the application waits for that output with no wait call pending. How long it waits is up to the application, which needs a limit of its own.

The limit should exceed the time that the slowest tool takes. Ten minutes would cut off healthy 15-minute simulations, whereas 20 minutes would let them finish. When the limit passes, the application ends the calls that are still running.